**Generation time for Claude smart reports**

Smart reports, which analyze how a team on a Claude Enterprise plan uses Claude, are not ready immediately after you click "Create report." Generation usually takes a few hours and can run longer at busy times. You get an email once the report is ready. Reports also show up in the "Smart reports" list in Analytics > Smart reports (claude.ai/analytics/insights).